Not every position in a conversation history is an acceptable place to split it if the recent turns contain thinking blocks that go back to Claude. On a model with preserved thinking, those blocks remain valid after a summary only while a set of requirements is met, and one requirement concerns where the split lands. These requirements are the conditions for kept thinking. They govern keep-tail compaction, a beta of the Messages API enabled by `compact-2026-09-04`, whenever the application returns thinking blocks on such a model.